# Decision Guide: Raise the Floor or Automate a Department's Workflow?

A company rolling out AI to knowledge workers can spread its effort across everyone or concentrate it on specific workflows. DoorDash co-founder and CTO Andy Fang described weighing both in an Office Hours interview with Boris Cherny, creator of Claude Code at Anthropic. Fang cautioned that DoorDash was still early and in an exploration phase for knowledge work, so his views below are provisional.

**If the aim is broad gains, raise the baseline.** This means saving the average person time on tasks that everybody has to do. Fang sees value in it: getting everybody even 10% more productive, he said, is huge at a company of DoorDash's scale.

**If the aim is to run a department much more efficiently, automate its workflows.** Fang thought this per-department or per-domain route might end up being the more impactful of the two. He also said that domain-specific workflows still call for a lot of exploration.

**If it is unclear which workflow to automate, be wary of choosing by decree.** Cherny warned that a leader who assigns automation top-down might pick the wrong workflow or the wrong person to automate it. Giving everyone freedom to experiment, he argued, brings surprises, as people automate things that leadership may not have known were bottlenecks.

**If leadership does not know a domain's problems, ask someone inside it.** Fang agreed with Cherny and explained that DoorDash was identifying "AI champions," people in sales, marketing, operations or support who gravitate to the tools and become prolific with them. He asks each champion what the domain's big pain points are, admitting, "Because I don't know." The champion then either streamlines the workflow with agents or helps coworkers through a shared set of skills.